**Why does every PHP example wrap `fopen()` in another call before uploading to Claude's Files API? It looks like boilerplate I could strip.**

That wrapper is required. In the Anthropic PHP SDK, the `file:` argument of `$client->files->upload()` accepts a `FileParam` object or a string, and the handle that `fopen()` returns is neither. Passing the handle directly throws a `TypeError`. `FileParam::fromResource()` turns the open handle into something the upload accepts:

```php
use Anthropic\Core\FileParam;

$file = $client->files->upload(
    file: FileParam::fromResource(fopen('upload_me.txt', 'r'), contentType: 'text/plain'),
);
```

So a file on disk takes three steps: import `Anthropic\Core\FileParam`, open the file, and wrap the handle. The Files API is out of beta, so `$client->files` needs no beta header, as long as the SDK is version 0.43.0 or later.